The verification script for a Claude Enterprise MCP tunnel release loops over the Helm chart and both images with cosign 3 or later. It prints `Verified` and the reference for each artifact that passes both checks, and it exits at the first failure. Three such lines mean that you deploy by these digests, copying the release to your private registry if you use one. With fewer lines, don't deploy.

```bash
(
  set -- \
    --certificate-identity-regexp '^https://github\.com/anthropics/(mcp-gateway|tunnel)/\.github/workflows/publish\.yml@refs/heads/main$' \
    --certificate-oidc-issuer https://token.actions.githubusercontent.com
  for REF in \
    us-docker.pkg.dev/anthropic-public-registry/charts/tunnel@<chart-digest> \
    us-docker.pkg.dev/anthropic-public-registry/images/tunnel-gateway@<gateway-digest> \
    us-docker.pkg.dev/anthropic-public-registry/images/tunnel-client@<client-digest>
  do
    cosign verify "$@" "$REF" > /dev/null &&
      cosign verify-attestation --type slsaprovenance1 "$@" "$REF" > /dev/null &&
      echo "Verified $REF" || exit 1
  done
)
```